**`/add-dir` with a subdirectory path**

Running `/add-dir` with the path of a subdirectory of the primary working directory loads that subdirectory's skills, commands and subagents in the middle of a Claude Code session. They stay loaded for the rest of the session, and Claude Code does not add a working directory in this case. The primary working directory is the one where the session started, unless the session has since moved. This use of the command requires Claude Code v2.1.257 or later.

```text
/add-dir packages/api
```